Mandatory, recommended, and optional are the three degrees of obligation that a Qodo coding rule can carry. A rule that must be followed has the severity ERROR, one that is recommended has the severity WARNING, and one that is optional has the severity RECOMMENDATION. This scheme organizes the rules fetched and enforced by Qodo Skills, the claude.com marketplace plugin that links Claude Code to the Qodo platform.